**Q: A teammate told me that with Anthropic's Engineering plugin installed, I can say something like "is this code safe?" and that's meant to bring up the code review skill. Is she right?**

She is. The description of the code-review skill, part of the Engineering plugin in anthropics/knowledge-work-plugins, lists "is this code safe?" as a trigger phrase, along with "review this before I merge". The same description says the skill is triggered by a PR (pull request) URL or a diff. It also names a set of situations: checking a change for N+1 queries, injection risks, missing edge cases or error handling gaps. A request about any of those four concerns falls within what the description says the skill is for.